The subscriber who linked a Claude Console organization under a personal Claude Max or Ultra plan may find that link gone, with the new API credits not yet claimable. The wait lasts until the new plan has been active for 7 days, and at that point claiming falls to a Team owner. This sequence is what follows an upgrade from Max or Ultra to Claude Team.